**What the file store holds, and who protects it**

The file store is the bucket or directory that backs the Files API (preview) on a self-hosted Claude Managed Agents server, and it holds the contents of each file. Those contents are not part of a database backup. The server doesn't encrypt them either. Both jobs, backing up the store and encrypting it, fall to you as the operator.